**"What is this cap I was asked about?" Support tickets at a contract-drafting tool**

The help desk of a small contract-drafting service keeps receiving tickets that the staff can't answer. One customer asks about a page where they had to approve something, another mentions a limit on spending, and a third forwards an email. The team connected its product through Linked billing, part of Claude Platform OAuth, but nobody has studied the customer's side.

With Linked billing, customers see three things: an approval page, spend caps, and emails. Anthropic's guide "What your customers see" covers all three so that developers can support their customers: https://platform.claude.com/docs/en/manage-claude/oauth-apps/linked-billing/what-your-customers-see. The team can sort its tickets into those three groups and write help-desk answers from the guide.

Claude Platform OAuth is a Beta Service. Its endpoints, parameters, and behavior can change during the beta, and it might not be suitable for production use.